`user.message` starts Claude Managed Agents (beta) scheduled runs whose work is changing records in outside systems, such as filing, escalating or closing tickets. Work of that kind leaves no artifact for the outcome grader to score, so `user.define_outcome` does not fit. The rule has a boundary: when a run produces a report, a dataset or a PR, it keeps `user.define_outcome`, even if the run goes on to email or post what it made.